A marketing coordinator at a regional theater has years of season announcements and a subscriber list in Mailchimp. She wants help writing new emails but fears losing the look that patrons recognize, and she has no wish to rebuild the list.

She can keep both with the Migma plugin for Claude. People who use Klaviyo, Mailchimp or HubSpot connect that platform to Migma and bring along their recent emails and their audience. Migma learns from the emails that already work for them and produces new ones in the same style, addressed to the same people. The theater also has a few HTML emails that a freelancer built outside Mailchimp. Those can come in as well, since Migma accepts HTML emails from anywhere else.